At a river conservation group, the executive director sees staff trying AI in separate corners. One person uses it to look into policy questions, another to draft newsletters, and a third to make sense of survey spreadsheets. She wants one shared training that speaks to all of them, and she worries that the group could drift from what it stands for as AI use spreads.

"AI Fluency for nonprofits" on Claude Academy covers that range. Its topics are research, writing, data analysis and organization-wide AI adoption, and it treats them with the aim of staying true to the organization's mission and values. The first three topics match what her staff already do, and the fourth matches her own job of bringing AI to the whole group. She can point everyone to it in the Claude for nonprofits collection.